**Q: Where does the IP Counsel plugin's portfolio tracker actually save my trademarks and patents? And can I file off the dates it shows?**

The `/ip-legal:portfolio` skill, part of the IP Counsel plugin (`ip-legal`) in Anthropic's claude-for-legal GitHub repository, keeps its register in one YAML file: `~/.claude/plugins/config/claude-for-legal/ip-legal/portfolio.yaml`.

You should not file on those dates without checking them. The file's own header warns against it:

```yaml
# IP Portfolio Register
# Generated: [date]
# Last updated: [date]
# Disclaimer: computed deadlines are reference only — confirm with USPTO/WIPO/
# relevant registry or the IP management system of record before acting.
```

Treat each computed deadline as a reference, and confirm it with the USPTO, WIPO, the relevant registry or your IP management system of record before you act on it.